**Q: Reviewing a PR that adds this to a Claude Managed Agents definition. What behavior am I approving?**

```json
{
  "multiagent": { "type": "multiagent_20261001" }
}
```

With nothing else set, you're approving `subagents` and `workflows`, which are both enabled by default. Each of them also has `inline_agents` enabled, meaning the agent, or a workflow it writes, may define its own agents when handing out work. The `multiagent_20261001` type lets one agent use subagents, dynamic workflows and an advisor model together, and each of the three can be switched on or off. Check the deployment target before merging: multiagent orchestration is in beta, and Amazon Bedrock takes only the `coordinator` type, so this definition isn't valid there.